Halfway through a long scoring run for a Claude-based gardening-advice bot, the homemade script dies, and its author has to start again from the first case. Another night, a single stuck case holds up everything behind it. The Claude API skill's eval runner, `shared/evals/report/runner-scaffold.mjs`, has protections for both built in: rep-aware filenames with resume (a rep is one repetition of a case) and a per-case wall-clock ceiling.

It also brings jittered backoff, a failure sidecar, a served-model assertion, frozen-pairwise-reference handling, a read-only `_state.json` and a harness-integrity gate, which holds the first run until the user approves the runner's files. A project without a proper runner to adapt gets all eight by copying the scaffold, filling in `loadCases`, `runCase` and `gradeCase`, and running it with `node` or `bun`.